`agentpolicy prepare` and `agentpolicy verify-sandbox` are the two proof commands that the dispatcher hook calls in the openshell-policy reference (`anthropics/claude-quickstarts`). The ceiling is a signed file stating the most network access a kind of agent may ever hold. The hook writes a new sandbox's starting policy only once `prepare` has proved it inside that ceiling. `verify-sandbox` proves the policy that the OpenShell gateway reports for the sandbox, right after the sandbox is made and each time it is reused or restarted. A reused sandbox that no longer fits gets replaced.